Dropping one suffix turns a discovery URL into the value that Claude Workload Identity Federation needs for Idira Secure Workload Access (SWA). Take tenant subdomain `acme` and trust domain `prod.example.com`, where `jwt.discovery_endpoints.oidc_discovery_url` is:

```text
https://acme.secretsmgr.cyberark.cloud/api/swa/trust-domains/prod.example.com/.well-known/openid-configuration
```

Without the trailing `/.well-known/openid-configuration`, what remains is the issuer URL:

```text
https://acme.secretsmgr.cyberark.cloud/api/swa/trust-domains/prod.example.com
```

Enter that shorter URL when you create the federation issuer on Claude Platform. It goes in the `issuer_url` field, next to `"jwks": {"type": "discovery"}`.